A chief operating officer at a hotel chain wants to know, before launch, how she will tell whether the Claude Enterprise rollout is working. Her admin, Lucas, also needs an answer on how long conversations stay around. Both fall under Visibility, the last of the five decisions in a Claude Enterprise rollout. Visibility settles what the company can measure and how long data is kept. It is how the outcomes of the other four decisions (Structure & Identity, Access, Governance and Spend) are measured, and it is decided after them. Lucas should settle what will be measured and choose the retention period carefully: the period can be changed later, but conversations already deleted under a shorter window are gone for good.